**One coding agent for three kinds of workspace**

A game studio's engineering lead, Tomasz, wants to give his team a coding agent, but his three programmers work differently. One lives on the command line, another rarely leaves her code editor, and the newest hire prefers an ordinary desktop app. Tomasz assumes he must choose a separate tool for each person.

Claude Code, the coding agent that reads a repository, edits files, and runs commands, is available in all three kinds of place. It is built into Claude Desktop, which suits the new hire. It runs in the terminal for the command-line programmer. It also runs in supported IDEs (integrated development environments), so the editor user can stay where she is, provided her IDE is one of the supported ones. Tomasz should check that before the rollout.